**How do I see who made a Security posture attestation?**

*My Enterprise Admin API key has `read:compliance_org_data`, and it reads Security posture for our Claude Enterprise organization. What does it need to also get the person behind an attestation?*

There are two ways to scope the key for that:

1. Hold `read:org_audit`, the read-only audit scope.
2. Hold both `read:compliance_user_data` and `read:compliance_org_data`, two Compliance API scopes.

You already have half of the second option, so the missing piece is `read:compliance_user_data`. One condition applies to either route: the key reads who made a Security posture attestation only where the endpoint returns that detail for the organization. Keep in mind too that Compliance API scopes function only while the Compliance API is on.